Dana maintains a kitchen-inventory assistant for a restaurant group. Her code rewrites the opening instructions whenever stock levels change, and her requests to the Claude API rarely get the cheaper rate for repeated text.

Two cache-hit principles from Anthropic's April 2, 2026 article on agent harness design apply. The API caches context up to a breakpoint and looks for a match with earlier entries, so both ordering and edits matter.

The first principle is "static first, dynamic last": order requests so that stable content, such as the system prompt and tools, comes first. The second is "messages for updates": instead of editing the prompt, append a `<system-reminder>` in messages. Dana would therefore leave the system prompt untouched at the front of the request and deliver each stock change as a `<system-reminder>` added to the messages.